**I'm setting up the Atlan plugin for Claude Code. I assume I need to generate an API key in Atlan first and paste it in somewhere?**

No API key is needed. The Atlan plugin for Claude Code, which links Claude Code to an Atlan data catalog, is powered by the Atlan MCP server and authenticates with OAuth 2.1. In practice, you sign in through a browser-based login flow, which opens when you run `/mcp` in Claude Code after installing the plugin. You can skip key generation entirely.